**Q: Claude passed my MCP tool an ID that's expired or doesn't exist. What should the tool return?**

Reply with an error message that says what to do next. The ID is a handle, which your MCP (Model Context Protocol) server returned when a tool created a record and which Claude sends back so the server can find that record. The same rule covers both cases: a handle that has expired and a handle that matches nothing.

On a room booking server, if `add_room` gets an `event_id` whose unfinished event was deleted after a time limit, the message could say that no event matches and that `create_event` starts a new one. If handles expire, also state the time limit in the description of the tool that returns them.